**`~~calendar` connector: included server and alternative**

`~~calendar` is the placeholder for the Calendar connector category in the Common Room plugin, a partner-built plugin in the anthropics/knowledge-work-plugins GitHub repository. In the plugin's files it stands for whichever calendar tool the user connects. The included server for this category is Google Calendar (via MCP). Outlook / Microsoft 365 Calendar is listed as another option for the same category.